Ahead of next year's budget, the tooling lead at a warehouse-automation vendor needs to know what Claude Code costs per engineer. So far she has divided the whole Claude bill by headcount, which mixes in the product's own API traffic.

The cost endpoint of the Usage and Cost Analytics API (beta) isolates it. She calls `GET /v1/organizations/analytics/cost` with her date range and:

```
products[]=claude_code&group_by[]=actor
```

The `products[]` filter keeps only Claude Code, and grouping by `actor` splits the cost by the identity that made the requests. The request needs `anthropic-beta: analytics-usage-cost-2026-08-24` and an `anthropic-version` header. The endpoint serves both Claude Console and Claude Enterprise organizations.

If her company has a Claude Console organization, the Claude Code Analytics API is a second option. It reports per-user Claude Code activity and estimated cost.